A customer with several overdue invoices receives a single reminder that covers all of them. Each invoice appears with its number, amount and due date, and the combined total follows the list. The most overdue invoice does not decide the tone. The customer's own payment-history score (`good-payer`, `occasionally-late` or `repeat-late`) decides it. This is the consolidation rule of invoice-chase, a skill in Anthropic's Small Business plugin.